Kofi manages content for a small creator agency and wants a Claude-based tool that writes video scripts in the right style for each topic. His team keeps arguing over which styles to support.

A routing workflow, in which Claude sorts each topic into a predefined category and the app applies that category's prompt template, needs exactly such a list. One example set for a video script generator has six genres:

- Entertainment: high-energy, culturally relevant content with trendy language
- Educational: clear, engaging explanations with relatable examples
- Comedy: sharp, unexpected content with clever observations and timing
- Personal vlog: authentic, intimate content with conversational storytelling
- Reviews: decisive, experience-based content highlighting strengths and weaknesses
- Storytelling: immersive content using vivid details and emotional connection

Kofi's developer writes one template per genre and lists the six names in the prompt that asks Claude to categorize the topic.